**Reading `{fields}` in a fallback credit error**

`{fields}` is a placeholder in one error of Claude's fallback credit beta (`fallback-credit-2026-07-01`). In a real response it lists settings from the refused request that the fallback model doesn't accept:

```text
fallback_credit_token: {fields} must be omitted from the retry to redeem the token
```

The response is a 400 `invalid_request_error`. Deleting the named fields and resending with the same token resolves it.